Attaching a tool that an agent never needs still costs tokens on each Claude API request. A Claude Cookbook experiment published August 9, 2026 showed this with a cached, medium-effort Sonnet agent adjudicating claims: its loop contained no numeric work to hand off, so the added tool changed nothing in accuracy (10/10 in both trials) and pushed the price to $0.0589 and $0.0581 per task from roughly $0.050. The tool in question was the code execution tool, type `code_execution_20260120`, which makes sense as a cost lever only when there is numeric work for it to take on.